Support tickets at an agricultural equipment dealer keep asking why one colleague can do something in Claude that another cannot. A developer proposes a troubleshooting page that shows what each access level permits, with an edit button to fix gaps on the spot.

The viewing half works with the Admin API for Claude Enterprise (claude.ai). `GET /v1/organizations/rbac_roles` lists the organization's custom roles, `GET /v1/organizations/rbac_roles/{rbac_role_id}` reads one, and `GET /v1/organizations/rbac_roles/{rbac_role_id}/permissions` shows the permissions that role grants. These endpoints accept an Enterprise Admin API key with `read:members`, and a `read:org_audit` key can call them too.

The edit button has no endpoint behind it. The API cannot change custom roles or their group attachments, which are managed in claude.ai organization settings, so the page should link to https://claude.ai/admin-settings. Custom-role endpoints are not available to Claude Console organizations.